**Reference map: where Messages API settings go in Claude Managed Agents**

Migrating to Claude Managed Agents (beta) leaves several choices in your hands, but most of them are declared in a new place. The agent definition is the object that you create to describe the agent, and the agent toolset is its `agent_toolset_20260401` tools entry.

| Setting in the Messages API | Location in Managed Agents |
| --- | --- |
| Model | Same field, on the agent definition |
| System prompt | Same field, on the agent definition |
| Custom tools | Declared with JSON Schema |
| Web search and web fetch `allowed_domains`, `blocked_domains`, `max_content_tokens`, `user_location` | Same fields, on the `web_search` and `web_fetch` entries of the toolset's `configs` array |
| Web search and web fetch `max_uses`, `citations`, `cache_control` | Not available |

**Timing of web settings.** The four fields that carry over are set once rather than repeated on every request.

**SDK spelling.** Java and PHP write these fields in camel case: `allowedDomains`, `blockedDomains`, `maxContentTokens`, `userLocation`. C# and Go capitalize the first letter as well, as in `AllowedDomains` and `MaxContentTokens`, and they call the array `Configs`.

**Execution of custom tools.** Your client still runs them. The trigger is the arrival of an `agent.custom_tool_use` event, not a step inside a request loop.

**Background material.** Information that the agent needs for its work can be injected in three ways: written into the system prompt, supplied as file resources, or provided through skills.